**Post-incident note: a Claude API research digest shipped half-finished**

*What happened.* A nightly job asked Claude to compile a digest of industry news with the `web_search` tool enabled. One morning the published digest covered only some of its topics. The job had treated every returned response as final without checking `stop_reason`.

*Background.* `web_search` is a server-executed tool, meaning Anthropic runs it. When Claude uses it, a loop turns inside Anthropic's infrastructure: Claude issues a query, reads what comes back, and judges whether another query is needed. The job's code has no role in those steps. One request can therefore stand for several searches, or several code executions when `code_execution` is enabled, all done before anything is returned.

*Cause.* That internal loop is capped at a limited number of iterations. The digest needed more rounds than the cap allowed, and the response arrived with `stop_reason: "pause_turn"`. This value, unlike `"end_turn"`, says that Claude was still working when the loop stopped.

*Fix.* On `"pause_turn"`, the job now sends the conversation again with the paused response included, and Claude resumes from the point it had reached. A paused response is never published.

*Related risk.* The team plans to add a client tool, one that its own code runs, for looking up subscriber interests. That opens a second route by which control comes back early. If Claude calls `web_search` and the client tool in one group of parallel calls, the response carries `stop_reason: "tool_use"` before the search has run. The remedy differs from the pause case: the job has to return the client tool's results, and the API then performs the search.